The `/imessage:configure` skill of Claude Code's iMessage plugin directs Claude to push back when a user asks for the `pairing` access policy. Claude is to explain the consequence, which is an auto-reply to everyone who texts the Mac. The request is accepted only if the user insists and confirms a dedicated line with few contacts, and even then the skill says to treat it as a one-off, not a recommendation.